Message, type, endpoint, request ID: those four items appear in the output each time an API call made by the beta Anthropic Terraform provider comes back with an error. The last of them matters most when you ask for a fix, because a problem report should include it. File the report as an issue in the provider's GitHub repository, at https://github.com/anthropics/terraform-provider-anthropic/issues.